No handler to write and no machine to run it on: some Claude API tools work once they are listed in `tools`. Claude takes care of the rest, while Anthropic's own infrastructure carries out all of the execution. Letting Claude search the web, fetch a URL or run code in a hosted container follows this pattern, through web search / fetch and code execution. Anthropic-provided tools that behave this way are called server-side tools.